**Design note: one error policy for Java and C# services calling the Claude API**

Two services, one on the Claude API Java SDK and one on the C# SDK, need the same behavior on failure. The policy separates retryable errors (429, 500 and above, network failures) from non-retryable ones (the remaining 4xx statuses). Each category handled differently gets its own `catch` clause, with subclasses ahead of base classes. A lone catch-all is ruled out because it loses the status distinction that the SDK's classes provide.

The names differ between the languages. Java's classes are in `com.anthropic.errors`.

| Condition | Java | C# |
|---|---|---|
| 400 | `BadRequestException` | `AnthropicBadRequestException` |
| 401 | `UnauthorizedException` | `AnthropicUnauthorizedException` |
| 403 | `PermissionDeniedException` | `AnthropicForbiddenException` |
| 404 | `NotFoundException` | `AnthropicNotFoundException` |
| 422 | `UnprocessableEntityException` | `AnthropicUnprocessableEntityException` |
| 429 | `RateLimitException` | `AnthropicRateLimitException` |
| 500 and above | `InternalServerException` | `Anthropic5xxException` |
| Network | `AnthropicIoException` | `AnthropicIOException` |
| Base | `AnthropicServiceException` | `AnthropicApiException` |

The network classes differ only in capitalization: `Io` in Java, `IO` in C#.

The starting chain in Java is `NotFoundException`, `RateLimitException`, `AnthropicServiceException`. In C# it is `AnthropicNotFoundException`, `AnthropicRateLimitException`, `AnthropicApiException`.

C# has one more level to work with: every 4xx exception also inherits from `Anthropic4xxException`. That includes the 429 class, so a clause for `Anthropic4xxException` belongs after `AnthropicRateLimitException`, or rate limits would be grouped with non-retryable errors.